**Q: We maintain a Beta MCP extension and need to make a breaking change. Does that go back to the Core Maintainers?**

No. After a Model Context Protocol extension enters Beta, SEP-3392 (created 2026-09-25) lets its Extension Maintainers approve changes without further Core Maintainer review. Consider first whether an additive change would do, since extensions SHOULD prefer things like new optional fields or capability flags. When a break is needed, it is permitted, but breaking changes SHOULD be infrequent and SHOULD be batched. You SHOULD announce it in the Working Group or Interest Group channel before merging. One step is mandatory: every breaking change MUST be recorded in a changelog, together with the revision that introduces it.